**Q: Users on my forum complain that similar posts get different rulings. Our guidelines are long and complicated. Can Claude help with that?**

Consistency of policy decisions is one of the indicators for using Claude in content moderation rather than a traditional ML or rules-based system. Thanks to its advanced reasoning capabilities, Claude can interpret complex moderation guidelines and apply them uniformly across the posts it reviews. That uniformity helps ensure all content is treated fairly. It also lowers the risk of inconsistent or biased rulings, which are the kind of decisions that wear away users' trust in a platform. You describe your moderation requirements in a prompt, so Claude has your guidelines to work from when it judges user-generated content.